Dolores, an IT generalist at an architecture firm, logged in to the proxy VM and ran `claude update` as herself. The proxy's account still reports the old version.

For the self-hosted Agent Proxy on a VM, the Claude Code that needs updating is the `claude` named in `ExecStart` of the unit, the proxy's systemd service file. Dolores works from her own terminal and her own login, and the command runs that `claude` as the proxy's account:

```bash
sudo -u agent-proxy -H /var/lib/agent-proxy/.local/bin/claude update
```

The account `agent-proxy` and the path shown must match her unit, so she substitutes her own values if they differ. On success, the command prints `Successfully updated from` with the old and new versions. The running Agent Proxy changes version only when it restarts.